**`vec2()` around a subtraction of positions**

`vec2()` from `claude-code/shader` marks a value as a position. A Claude Code mod's TypeScript shader needs it after subtracting two positions, such as `pixel.point - pointer.at`. The subtraction does operate on both x and y, in points, yet its result is typed as a plain number, and wrapping it in `vec2()` makes it a position again. This applies to shaders for `Shader` backdrops in the Desktop app's Code tab, which require Claude Code v2.1.326 or later.

```typescript
const near = smoothstep(200, 0, length(vec2(pixel.point - pointer.at)))
```